**`left_mouse_up` (Claude beta browser toolset)**

`left_mouse_up` belongs to the browser toolset in the Claude beta Messages API. It releases the left mouse button at a viewport coordinate, meaning a point measured in pixels within the browser viewport. Its input type is `BetaBrowserLeftMouseUpInput`. A call appears as a `tool_use` block with `name: "left_mouse_up"` and `toolset_name: "browser"`. It is the counterpart of `left_mouse_down`, which presses and holds the same button.